# Decision guide: trimming Claude Code's system prompt

Two Claude Code environment variables reduce the system prompt, the standing instructions sent to the model, and they differ in how much of the product remains.

| Goal | Setting |
|---|---|
| Minimal prompt and a small tool set | `CLAUDE_CODE_SIMPLE=1` |
| Shorter prompt, all tools kept | `CLAUDE_CODE_SIMPLE_SYSTEM_PROMPT=1` |
| Full prompt on every model | `CLAUDE_CODE_SIMPLE_SYSTEM_PROMPT=0` |

**Choose `CLAUDE_CODE_SIMPLE=1` when shell access and file work are enough.** It does the same thing as the `--bare` flag. Claude Code runs with a minimal system prompt and the Bash, file read, and file edit tools, and MCP (Model Context Protocol) tools passed through `--mcp-config` are still available. To reach the Anthropic API in this mode, put `ANTHROPIC_API_KEY` in the environment or supply an `apiKeyHelper` in `--settings`.

**Choose `CLAUDE_CODE_SIMPLE_SYSTEM_PROMPT=1` when only the prompt should shrink.** This selects a shorter prompt with abbreviated tool descriptions on any model. The full tool set, hooks, MCP servers, and CLAUDE.md discovery stay in place under both the short and the full prompt.

**Choose `0` when the full prompt must be used.** The values `0`, `false`, `no`, and `off` all select it on any model, and they win even where an experiment or server configuration would have picked the shorter one.

**Leave `CLAUDE_CODE_SIMPLE_SYSTEM_PROMPT` unset to accept the per-model default.** Claude Code then uses the full prompt for Haiku 4.5, Sonnet 5, Opus 4.7, and earlier models in those families, and the shorter prompt for newer models. Someone moving from Opus 4.7 to a newer model who wants to keep the full prompt can pin it:

```bash
export CLAUDE_CODE_SIMPLE_SYSTEM_PROMPT=0
claude
```